Each time a new MCP specification revision comes out, a QA analyst reads every line of the change list, hunting for anything being phased out or already gone. She would rather jump straight to those items.

SEP-2596, the Model Context Protocol feature lifecycle policy created 2026-04-17 and now Final, introduced two standing headings in the specification's `changelog.mdx`: "Deprecated" and "Removed". They sit next to the Major, Minor, and Other groupings that already existed. A feature scheduled for retirement gets an entry under "Deprecated" in the revision where that takes effect. When a feature is deleted, its entry under "Removed" links to the deprecation SEP and to the last Final revision that still contained it.

Reading those two headings tells her which tests will need migrating. SEP-2596 itself is a historical record, and the changelog and current specification are authoritative.